The cold-start-interview skill in Anthropic's commercial-legal plugin (claude-for-legal repository) branches on whether the user shares an escalation matrix, the document that says who must approve which contract decisions. When one is shared, Claude is told to read it, extract the matrix directly, confirm anything ambiguous and skip the escalation questions. When none is uploaded, Claude asks the questions. At the end of Part 3 it then offers to write the answers up as a standalone escalation matrix that the team can circulate, post on a wiki or hand to someone new.